Luis manages a mobile app and keeps pasting the same paragraph of conventions into every new Claude Code session. With six sessions open, he also loses track of which ones are waiting for an answer.

A Claude Code project addresses both problems. It is one ongoing conversation at claude.ai/code or in the desktop app. Within it, Claude starts parallel sessions called threads, gives each thread the project's instructions, and shows Luis which threads need him. His conventions belong in those instructions, so every thread receives them.

Threads run in the cloud. If Luis asks, they can instead run on his own computer through Remote Control. Projects are in public beta on the Pro, Max, Ultra, Team, and Enterprise plans, so he needs one of those plans to use them.